Before pitching investors, the founder of a language-learning app fills in a cost spreadsheet and adds a pessimistic column titled "after the launch discount ends." She had read that the newest Sonnet model started at an introductory rate and assumed the rate would expire.

That column can go. Claude Sonnet 5, the next generation of Anthropic's Sonnet model family, launched on June 30, 2026 under the model ID `claude-sonnet-5`. It was priced at $2 / $10 USD per MTok (million tokens). The figure was called introductory at launch, and on August 10, 2026 it was made the standard price.

One other launch detail belongs in her forecast. Claude Sonnet 5 arrived with a new tokenizer that produced approximately 30% more tokens for the same text, varying with content and workload shape, so token counts carried over from older estimates need fresh measurement.